A museum educator named Odile wants her Python script to ask Claude for short exhibit captions. She has the Anthropic Python SDK installed and a client created, but she doesn't know which call sends the question or what she must fill in.

The core function for API requests is `client.messages.create()`, and it requires three parameters:

- `model` is the name of the Claude model to use.
- `max_tokens` is a safety limit on response length, not a target.
- `messages` is the conversation history being sent to Claude.

With the `anthropic<1` package and `claude-haiku-4-5`, the pairing used in the Claude Academy course "Building with the Claude API," her call supplies all three:

```python
from anthropic import Anthropic

client = Anthropic()
message = client.messages.create(
    model="claude-haiku-4-5",
    max_tokens=1000,
    messages=[{"role": "user", "content": "Write a caption for a Roman oil lamp."}]
)
```